**Delete** removes a design or slide deck in Claude Desktop for Claude for Government. To use it, click **Artifacts** in the sidebar, open the menu on the design or deck, select **Delete**, and confirm. Designs and decks come from Design and Slides, a feature in beta that requires Claude Desktop 6.6395.0 or later and stays off until administrators turn it on.